A part-time finance chief is preparing slides for a client's directors. The client's founder has been getting figures by chatting with Claude through the Finaloop plugin, and the finance chief asks what the plugin promises about accuracy, since directors will question any number that does not tie out.

Finaloop's listing on the Claude marketplace speaks to this directly. It claims that every answer is reconciled to the penny, and it calls the results "numbers you can defend in a board meeting." The same listing says the plugin works on accrual-grade accounting data drawn from connected sources such as Shopify, Stripe, banks and payroll. When the finance chief reports this to the founder, the accurate wording is that to-the-penny reconciliation is what Finaloop's listing claims, and that the claim covers every answer.